A patent-landscape startup wants a policy that automatically adopts every new Claude release, on the theory that newer always means cheaper and better. It runs a coding agent and a research agent.

Anthropic's measurements support part of the theory. On the coding benchmarks it measured, no upgrade within a model family solved fewer tasks, and most cost less per solved task. There are exceptions, though. On SWE-bench Pro problems, Claude Opus 5 solved more than Claude Opus 4.8 but cost more per solved task, as did Claude Fable 5.2 at `high` effort against Claude Fable 5.1. On the research benchmark DeepResearch Bench II the trade ran the other way: Claude Fable 5.2 cost less per task than Claude Fable 5.1 at each effort level and scored lower.

The startup replaces auto-adoption with a test gate, comparing each new model's score and cost per completed task against the current one's, separately for each agent.